Columns that begin with `active_users` can't be added up in the **By organization** and **By billing account** CSV files from the Claude for Government tenant **Analytics** page (in beta, in the tenant admin portal). A user who moved between organizations can be counted in more than one line of those files. The **Totals** file, which has one line for all selected organizations together, provides `active_users_counted_once` for a count without repeats.